**Two places to intervene: what is retrieved and what the model has learned**

A system that uses Claude on legal material can fall short in finding the right document or in writing the right summary. Each weakness has its own advanced remedy, and the two act on different parts of the system.

*Retrieval.* Retrieval-augmented generation (RAG) is the common method for searching a set of documents with a large language model. In its basic form it might not be enough when the files are large, or when precise retrieval matters greatly. Summary indexed documents is an advanced RAG approach for exploring such collections. It starts with Claude producing one concise summary for each document in the corpus. When a query arrives, Claude ranks those summaries by their relevance to it. Compared with traditional RAG methods, the ranking is more efficient and takes less context. Consider a litigation team asking which of its filings discuss a particular supplier dispute: Claude weighs the question against the short summary of each filing, and the ranking indicates which filings to retrieve.

*The model.* Fine-tuning, currently available only through Amazon Bedrock, changes Claude itself. The model is retrained on a curated dataset, which adjusts its weights and parameters. This helps Claude adapt to what a specific legal domain requires and summarize according to the developer's standards. The same litigation team would consider it if the correct filing were found but its summary repeatedly failed to meet the team's expectations.

Summary indexing involves no retraining, since it consists of a summarizing step and a ranking step.